**Deleting a file or creating a skill: which event type?**

A write or delete verb does not make a Claude Platform on AWS call a control-plane operation in CloudTrail. Removing a file with `DeleteFile`, adding a skill with `CreateSkill` and editing a user profile with `UpdateUserProfile` all share a class with sending messages, running batches, looking up models and reading usage or cost. Claude Managed Agents actions join them, apart from those for vaults and webhooks. The class is the Data event, used for high-volume data-plane operations.